**My understanding is that the commercial-legal plugin's profile has three risk levels and a traffic-light scheme for NDAs. Have I got that right, and where do approvers live?**

That's correct. In the practice profile used by Anthropic's commercial-legal plugin (from the claude-for-legal repository), risk posture takes one of three values: conservative, middle or aggressive. The choice bears on fallback positions and on escalation triggers. The NDA triage preferences group defines what green, yellow and red look like for inbound NDAs. Approvers are kept in the People group, which holds the escalation chain and lists approvers both by dollar threshold and by clause type. Each of these groups can be changed with `/commercial-legal:customize`.